**From an MCP notification back to the call it concerns**

When a Model Context Protocol server pushes `notifications/tools/list_changed`, the affected call is `tools/list`, and `notifications/prompts/list_changed` corresponds to `prompts/list`. A `notifications/resources/list_changed` message covers two calls, `resources/list` and `resources/templates/list`. The remaining type, `notifications/resources/updated`, pairs with `resources/read`. This mapping of push notifications to methods is how SEP-2549 (created 2026-04-09) described change discovery when it proposed time-to-live caching. Protocol changes after that proposal was finalized are not part of its description.